**Starting without a CLAUDE.md**

CLAUDE.md is the Markdown file that gives Claude Code persistent memory about a project, yet Claude Academy's Claude Code 101 course recommends beginning a project without one. Working this way shows you where you constantly have to course-correct Claude. The file you write afterward stays compact and focused on only the necessary information. When you're ready, `/init` has Claude generate one for you.